Amazon Bedrock, Claude Platform on AWS, Google Cloud's Agent Platform and Microsoft Foundry can't reach the Anthropic-hosted infrastructure that delivers Claude Code's push notifications. Where delivery works, Claude can proactively alert the user with a short text, ideally below 200 characters because mobile operating systems cut off longer ones.

```typescript
const input = { message: "The test run finished with no failures.", status: "proactive" };
```

`message` is required and `status` is optional. The tool is `PushNotification`, typed as `PushNotificationInput` in the TypeScript Agent SDK.